Before quoting figures in a quarterly report, an analyst at a nonprofit asks a fair question: when email delivery numbers appear in a Claude conversation, where did they come from? Her director will want the origin named in a footnote.

If the numbers arrived through the Validity Engage plugin for Claude, the origin is Validity itself. According to the plugin's Claude marketplace listing, "Data is pulled directly from Validity's API's and surfaced in Claude." An API is the interface through which one program requests data from another. The plugin fetches from Validity's APIs, and Claude is the place where the results show up. This applies to the Inbox placement, Deliverability and Competitor Intelligence & Inspiration data that the plugin retrieves, so her footnote can credit Validity as the provider. Access depends on an authenticated Validity account.